Eight tools make up the set that Claude uses to work with tasks, lists, comments and day plans in one marketplace connector. Three are named for viewing (`view_lists`, `view_plan`, `view_task`), one for searching (`search_tasks`) and four for saving (`save_comment`, `save_list`, `save_plan`, `save_task`). The connector that supplies them is Taskaid, a personal workspace for task management and day planning in the Claude marketplace.